A bike-share operator's support assistant no longer writes to the company's Google Cloud bucket, and an engineer proposes a shortcut for cutting Anthropic off: switch off the encryption key today and skip the emails. The bucket is customer-owned storage for Enterprise Frontier Safeguards (EFS, in beta), which keeps a workspace's Sealed Safety Data in the customer's own cloud account.

The shortcut fails on two counts. With the key disabled, Anthropic's accounts can still list and delete objects, so their access hasn't ended. Anthropic also needs that access after the writes stop, to read what is stored and to delete what has expired.

The engineer should instead contact the Anthropic account team and wait for an answer. Anthropic's grants come off the bucket only once that team confirms that Anthropic has stopped using it.